A new hire on a support team sees colleagues type a mention in the company chat and get a reply from an AI agent. He asks his team lead what is answering and what runs behind it.

The README of claude-tag-troubleshoot, a Claude Code plugin in Anthropic's anthropics/claude-tag-plugins repository, gives a short definition. It says @Claude is the agent that responds when a user tags `@Claude` in a connected chat surface. It also says the agent is "backed by remote Claude Code sessions."

So the team lead can explain it in two parts. The part people see is the tag: someone writes `@Claude` in a chat surface that has been connected, and the agent responds. Behind that is a remote Claude Code session. That session is also where the plugin's diagnostic works, since its `debug-plugins` skill runs from inside a running session.